A market-research startup capped what each agent job may spend. One job stopped midway, and the developer's script keeps sending "please continue" with no effect.

The job is a Claude Managed Agents session (beta `client.beta.sessions` API), and its `session.status_idle` event has `stop_reason.type` `budget_reached`. The session hit its spend cap and paused. The state is not terminal, but no event can resume it, which is why the extra messages do not restart the work.

Two choices remain. The developer can change the session's `budget`, typically by raising it, or remove it, and either update resumes the session. Otherwise the client treats the session as done. A TypeScript stream loop should therefore break on this stop reason unless the product intends to update the budget:

```ts
for await (const event of stream) {
  if (event.type === 'session.status_terminated') break
  if (event.type === 'session.status_idle' && event.stop_reason.type !== 'requires_action') break
}
```